A delivery manager at a consulting firm wants her team to hear about AI coding tools from someone who built one. Her consultants are spread across client sites, and no single meeting time works for all of them.

Anthropic offers a webinar that fits: "Claude Code for Service Delivery: Learn from Boris Cherny, Head of Claude Code." It is available on demand, so each consultant can watch at a convenient time. The session is dedicated to professional services delivery teams, which is the audience she manages.

Boris Cherny leads the session, and it includes dedicated time for Q&A with him. Janak Sevak (Applied AI at Anthropic) and Katey Gama (GTM, Industries at Anthropic) are also featured speakers. The webinar is at https://claude.com/resources/webinars/claude-code-service-delivery.